**What do I ask our AWS administrator to do for Claude API federation?**

*I don't own the AWS account, so I have to file a ticket. What goes in it for STS-based Workload Identity Federation?*

List three items, in this order:

1. Enable **Outbound web identity federation** for the AWS account. It is an account-level flag under **IAM > Account settings**, and it is off by default.
2. Grant the IAM role that the workload runs as the `sts:GetWebIdentityToken` permission.
3. Send you the account's STS issuer URL, which has the form `https://<uuid>.tokens.sts.global.api.aws` and appears on that same settings page after step 1.

That covers the AWS side. You then register the issuer URL with Anthropic as a federation issuer, alongside a service account and a federation rule.